**From a prompt to a Ruby object**

Turning Claude's reply into an instance of your own class takes three steps with the Anthropic Ruby SDK. Define the class on top of `Anthropic::BaseModel`, send a normal request that names the class as its format, and read the parsed object from the returned message. The request is `messages.create` with the structured outputs parameter `output_config`, and the reader is `parsed_output`, which yields the model instance (or `nil`).

```ruby
class FamousNumber < Anthropic::BaseModel
  required :value, Float
end

class Output < Anthropic::BaseModel
  required :numbers, Anthropic::ArrayOf[FamousNumber]
end

# anthropic is an Anthropic::Client
message = anthropic.messages.create(
  model: "claude-sonnet-5-6",
  max_tokens: 1024,
  messages: [{role: "user", content: "give me some famous numbers"}],
  output_config: {format: Output}
)

message.parsed_output # => #<Output numbers=[...]>
```